Setting up and tearing down per-session Claude Managed Agents (beta) pods on Kubernetes each involve more than one Helm command. Teardown starts with stopping the dispatcher and deleting the sandboxes, ordered as the install guide's Removal section says, because a bare `helm uninstall` strips the network policies from sandboxes that keep running. Setup ends with the guide's preflight check, after this command installs the `cma-sandboxes` chart:

```bash
helm install cma \
  oci://us-docker.pkg.dev/anthropic-public-registry/sandboxes/charts/cma-sandboxes \
  --version 0.1.2 --namespace cma -f cma-values.yaml --wait
```